Every weekday morning, a small online shop wants an agent to review overnight orders and write a restocking summary. The developer keeps a tiny server alive for one purpose: a timer on it fires a script that starts the agent. When that server goes down, the summary never arrives.

Claude Managed Agents covers this with scheduled deployments, added June 9, 2026. A scheduled deployment runs sessions, which are individual runs of an agent, on a cron schedule. Cron is a common format for recurring times, such as a fixed hour each weekday. Developers who use scheduled deployments don't manage their own scheduler.

The shop sets up a scheduled deployment for the restocking agent with the morning schedule and retires the timer server. Since June 30, 2026, Claude Managed Agents webhooks also cover deployment runs, so the shop can react to a failed scheduled run without polling.